Users of a home-gardening coach complain that every new chat starts from nothing. They retype which beds get shade and which tomatoes failed last year. The developer has been pasting hand-written notes into each prompt as a stopgap.

The memory tool on the Claude API fits this need. It lets Claude store and retrieve information across conversations through a memory file directory, and the files persist between sessions. Claude can create, read, update and delete those files.

For the coach, Claude could create a file about the garden layout in one chat, read it in the next, update it when a bed is replanted, and delete notes that no longer apply. The files sit in a `/memories` directory. Because the tool is client-side, the developer's own implementation controls where they are stored.